Patent drafting, freedom-to-operate opinions, and claim charts for infringement and invalidity are examples of deeper work that runs outside the read-only connector used in Claude. A user who needs them follows the link included with each connector result. That link leads to the Patlytics web app, which handles these tasks for users of the Patlytics connector.